**What do I need installed before building an MCP server in TypeScript?**

*Q: I want to follow the "Build an MCP server" quickstart in TypeScript, the one with the weather server. My laptop has an older Node from a while back. Is that good enough?*

It depends on how old. The TypeScript version of the Model Context Protocol (MCP) weather server quickstart requires Node.js 24 or higher and the TypeScript MCP SDK 2.0.0 or higher. Check what you have:

```bash
node --version
npm --version
```

If the first command prints a version below 24, or either command isn't found, download Node.js and npm from nodejs.org before going further. The quickstart also assumes that you're already familiar with TypeScript and with LLMs like Claude.